**Why does k12-lesson-plan-creation make Claude set explicit row heights in tables instead of letting the layout size them?**

Because a row left to size itself around empty cells collapses to almost nothing. The `claude-artifact.md` guide in Anthropic's `k12-lesson-plan-creation` skill therefore tells Claude to set a height on every row someone writes in. A student's cell gets about an inch and a half, and up to two inches for the youngest students. Rows on the observation grid, part of the observation template that the teacher writes on during class, get 1+ inches. That grid also starts a page of its own, and its rows share that page.